**Q: How do I split a `SKILL.md` into metadata and instructions?**

An Agent Skills `SKILL.md` file has two parts: YAML frontmatter between `---` delimiters, then a markdown body after the closing delimiter.

```markdown
---
name: data-analysis
description: Analyze datasets, generate charts, and create summary reports.
---
The markdown body goes here.
```

Your client parses it in three steps:

1. Locate the opening `---` at the start of the file and the closing `---` that follows it.
2. Parse the text between them as YAML. Extract `name` and `description`, which are required, along with any optional fields.
3. Take everything after the closing `---`, trim it, and treat the result as the skill's body content.